**Does a `warn` scan result block a plugin release?**

*Building a gate for the Claude Enterprise Plugins API. Currently I allow only `pass`.*

Your gate is stricter than the platform. While content scanning (an organization setting in claude.ai) is on, a version whose `content_scan` has `status` `completed` and `assessment` `pass` or `warn` is not withheld from members, and you may make it the served version. The same holds when `content_scan` is `null`, which means the version was never scanned.

A scan still in progress is the case to handle: with `status` `processing`, the plugin is withheld from members while that version is served, and a request to change the served version to it returns `409 scan_pending`. Passing the scan isn't sufficient for access, since the plugin's installation settings must also make it available to the member.